**Preflight count blows up with `invalid_request_error` the moment I add code execution. Same payload is fine on Messages. Bug?**

This is expected behavior. Claude's token counting endpoint (`messages/count_tokens`) refuses a few inputs that the Messages API accepts, and server tools are among them. Code execution, web search, web fetch and tool search all trigger `invalid_request_error`, as does every other server tool except the advisor tool. Requests that use the MCP connector fail with the same error.

For these payloads, the token figure comes after the call. Send the request to the Messages API and read the `usage` object in the response, which reports the tokens used. If your preflight step runs on every request, skip it for any that include a non-advisor server tool or MCP servers.